**Q: Shape of an extracted claim in Clinical Trial Forecast?**

One entry per checkable claim. The claim-extraction prompt of the Clinical Trial Forecast skill, in Anthropic's `anthropics/life-sciences` repository, asks Claude to put the report's verbatim text in `claim` and the surrounding 1-2 sentences in `context`, and to record the name of the report section and the kind of claim. The wording in `claim` must match the report exactly; the prompt says "Do not paraphrase." If a paragraph of the forecast report holds several checkable claims, the one-entry rule gives each its own entry.